Priya builds a tutoring app for secondary-school students. To get better answers on word problems, she has been making two API calls: one asking the model to sketch out steps, and a second asking for the final answer based on those steps. She wonders whether Claude can do the working-out on its own within a single request.

Extended thinking is the Claude feature that fits. It lets Claude reason step by step before it produces a final response. With extended thinking enabled, Claude first generates internal reasoning tokens, often called a chain of thought, and then delivers the answer. Math and multi-step logic are among the tasks where it helps, so her word problems qualify. On Claude Opus 5, thinking is adaptive and on by default, and Claude decides dynamically when to think and how much.